A restaurant group's marketer wrote down house rules once (sentence-case headings, no exclamation marks) and now sees new menu edits ignoring them. The rules live in the project's CLAUDE.md file. When a project moves from standalone Claude Design (claude.ai/design) to Claude, that file moves with it, but Claude doesn't follow it automatically. He either states the rules in the chat or asks Claude to read the file, for example: "Read CLAUDE.md, then update the brunch page."

Naming the page matters too. In a project with several pages, he tells Claude which page to change. If pages share a style or script file, a change to that file shows on all of them, so a heading color altered in a shared style file for brunch also appears on the dinner and drinks pages that use it.